# Decision Guide: Using `anthropic_rate_limits` Across Several Organizations

A Terraform configuration that reads rate limits from more than one Anthropic organization has to account for which results of the `anthropic_rate_limits` data source stay constant. The data source is part of the Anthropic Terraform provider, a public beta, and returns rate-limit entries in a list named `items`. Each entry applies to a rate-limit group.

**Which identifier matches the same group in two organizations?** Use the group's `id`. It is an opaque string, `rlg_01VPTCmyiu5ZLsWkcxYG2pY8` in the documented example, that is the same in every organization and never changes. The entry's own `id` is unsuitable for this purpose because it differs per organization.

**Can the `models` list serve as the match instead?** It is a weaker choice for two reasons. The list gives the model names, including aliases, that an entry's limits apply to, but it covers only the models that the organization has access to and so can differ between organizations. It is also `null` whenever `group.type` is not `"model_group"`, which leaves nothing to compare for those entries.

**Should `max_items` be set?** This optional number is the maximum count of items to fetch. For a complete comparison, leave it unset or set it to 0, since either choice fetches all items. Give it another value only when a capped result is acceptable.

```hcl
data "anthropic_rate_limits" "complete" {
  max_items = 0
}
```